A developer who has just inherited a service doesn't know what it measures or how those measurements are labelled in Datadog. The datadog-api skill's reference, in Anthropic's claude-tag-plugins repository, lists the endpoints for finding out.

`GET /api/v1/metrics` lists actively reporting metric names and takes `from` in unix seconds. `GET /api/v2/metrics` lists tag-configured or queryable metrics, with the params `filter[configured]`, `filter[tags_configured]`, `filter[queried]` and `window[seconds]`; these bracketed params need `curl -g`. If he finds an old script calling `GET /api/v1/search` with `q=metrics:<prefix>`, he should replace it, since that endpoint is deprecated in favor of `/api/v2/metrics`.

Once he has a metric name, two calls show its tags. `GET /api/v2/metrics/{name}/tags` returns the tags configured on the metric, while `GET /api/v2/metrics/{name}/all-tags` returns all tag keys and values actively reporting.